**Q: Any way to keep the Claude Code advisor after the January 2027 shutoff?**

Yes. The advisor, the deprecated feature that lets Claude consult a second model mid-task, can be kept after it turns off by setting an environment variable to `1`:

```
CLAUDE_CODE_ENABLE_DEPRECATED_ADVISOR=1
```

Restart Claude Code after setting it. The variable requires Claude Code v2.1.353 or later, so update first if you're on an older version.

The feature remains deprecated when you do this, and its behavior, pricing, and availability may change. Anthropic's recommendation is to pick a single strong model with `/model`, since Claude Code has been optimized to run without the advisor.